**Q: I'm new to plugins and honestly not sure how to phrase things. What would I actually type to Claude once I've added ZipRecruiter?**

Ordinary sentences work. The ZipRecruiter plugin's listing in the Claude marketplace gives three example prompts:

- "Find part time warehouse jobs near me"
- "Find remote customer service jobs that pay at least $20 an hour"
- "Apply to the second job"

The first asks for a kind of work, part time hours and a nearby location. The second asks for remote work with a minimum hourly wage. The third is an application request that points to a job by its position. To apply in the chat, you sign in to or create a ZipRecruiter account.